**Q: The NDA triage wants me to check with an attorney, but I don't have one. Where does it send me?**

The nda-review skill in Anthropic's commercial-legal plugin (claude-for-legal repository) points non-lawyers who need an attorney, solicitor, barrister or other authorised legal professional to their professional regulator for a referral service. This pointer appears at the gate before a GREEN NDA moves to signature.

It names the state bar in the US, the SRA or the Bar Standards Board in England & Wales, and the Law Society in Scotland, Northern Ireland, Ireland, Canada or Australia. For anywhere else, it says to contact your jurisdiction's equivalent.